Imagine two Model Context Protocol (MCP) servers that each offer a search tool, one for open bugs and one for project records, both attached to a Messages API request for `claude-opus-5-6`. If both descriptions are vague, the model has little to tell them apart by. Spelling out exactly what each one searches improves selection accuracy, because with many tools available through the beta MCP connector, Claude picks on the basis of tool names and descriptions.